**Q: Our IT team controls DNS for the company domain, and I have no access. Does that block the homepage for our Claude Linked billing app?**

It depends on whether your organization has already proven that domain. If it has, you don't need to change its DNS records. If it hasn't, you must be able to change them, so arrange that with IT before you publish.

Two other homepage checks apply before publishing a Linked billing app (a Claude Platform OAuth beta feature). The homepage has to be set, either in the **Prove your domain** step of the checklist on the app's page in the Claude Console or on the **Appearance** tab. It also has to be on a domain of your own. Moving it to a hosting service's shared domain to get around IT won't work, because shared domains don't qualify.